Runbook auditor is an agent idea from the Agent SDK workshop (anthropics/agent-sdk-workshop) that checks runbooks against recent incidents to answer one question: which ones are stale? The workshop's existing tool library covers it through the `ops` and `knowledge` tool categories, with no new tool required. It uses just one sub-agent, `verifier`.